**Preflight checklist before touching the Claude Compliance API toggle**

Work through these questions in order. Stop at the first one that rules the change out.

**1. Is this a Claude Console organization with Enterprise Frontier Safeguards?**
If so, the organization cannot make the change itself. Safety Cases and Access Transparency both need the Compliance API, so self-service disabling is unavailable. Go to question 4.

**2. Can the organization accept a hole in its records that never closes?**
Any activity or transcript that isn't captured during the off period is gone for good. Turning the Compliance API back on later recovers none of it. If someone will want that period's Activity Feed events (the organization-wide activity log) or local session transcripts, leave the Compliance API on.

**3. Has each affected consumer been identified?**
One control, the **Compliance API** toggle used at setup, also turns the feature off, and four kinds of data respond differently:

- *Activity Feed events:* new activity goes unrecorded, while earlier events are kept.
- *Access Transparency events (enrolled organizations):* recording continues, and reading is blocked.
- *Local session transcripts (Claude Enterprise organizations):* content capture stops.
- *Plugins, connectors, and connector requests:* Admin API reads with `read:compliance_org_data` stop working.

If every owner of these has agreed, switch the toggle off.

**4. Is the organization unable to turn it off?**
Take the request to the organization's Anthropic account team. Anthropic support, at https://support.claude.com, is the other route.